**Q: Refunded Shopify orders don't count as sales in the inventory-planner skill, correct? And what about bundles?**

A: Correct. For Shopify data, the inventory-planner skill in Anthropic's Small Business plugin excludes both cancelled and refunded orders from units sold. Bundles and kits need a different kind of care. Selling a bundle consumes the stock of its components, so the numbers depend on how the store tracks those components. If the store uses bundles, the skill tells Claude to ask how components are tracked before trusting the numbers. Both points appear in the Shopify watch list of the skill's `data_sources.md` file, alongside multi-location inventory and variants.